Diego, a web developer at a small agency, keeps an inventory of every add-on his team uses, noting what each one contains and which address it talks to. He needs to fill in a row for a tag management plugin in Claude.

For Google Tag Manager by Markifact, the "What's included" part of its Claude marketplace listing gives three items. The first is a connector named Markifact, which connects to `api.markifact.com`. The other two are skills, each described with the situations it is for. One is `getting-started`, for onboarding and guidance on the plugin's workflow. The other is `google-tag-manager`, for working with Google Tag Manager (GTM) through Markifact.

Diego's row ends up short: one connector, Markifact, with the host `api.markifact.com`, and two skills, `getting-started` and `google-tag-manager`.